An infrastructure administrator named Priyanka is reviewing a team's plan for a Claude API agent that keeps notes between sessions. Her question is practical: which machine will hold the notes, and who writes them there?

With the Claude API memory tool (`memory_20250818`), the answer is the team's own application. The tool operates client-side. Claude issues a tool call that describes a memory operation, such as creating or viewing a file, and the application executes that operation locally and returns a result. The developers therefore have complete control over where and how the data is stored. In the Claude Cookbook's Python sample handler, the location is a constructor argument, with a temporary directory as the fallback:

```python
def __init__(self, base_dir: str | None = None):
    self.base = Path(base_dir or tempfile.mkdtemp(prefix="memory_"))
    self.base.mkdir(parents=True, exist_ok=True)
```

Priyanka can name a directory, and the team passes it as `base_dir`.